`BatchCreateParams` is the argument passed to `client.Messages.Batches.Create` in the Anthropic C# SDK when a new batch is submitted to the Claude Message Batches API. Its `Requests` property holds the individual requests that make up the batch. The call is awaited, and the value it yields is the batch, whose `ID` is used in later calls.

```csharp
var batch = await client.Messages.Batches.Create(new BatchCreateParams
{
    Requests =
    [
        new()
        {
            CustomID = "greeting",
            Params = new()
            {
                Model = "claude-opus-5-6",
                MaxTokens = 1024,
                Messages = [new UserMessageParam { Content = "Hello" }],
            },
        },
    ],
});
```